**Dropping the caption step from a sailing assistant**

A sailing-club assistant asks a weather tool for radar snapshots through the Claude API's MCP connector, which links Claude to tools on an MCP server. To get the picture's meaning across, the developer bolted on a step that writes a text caption for each snapshot, and details keep getting lost.

Images from MCP tools, launched in beta for the MCP connector on December 18, 2026, remove the need for that step. When a request sends the `mcp-client-2026-11-21` beta header, Claude receives the images that a tool returns. The response includes them as well, inside the `mcp_tool_result` block.

The developer adds that beta header, lets the weather tool return the radar image itself, and reads the `mcp_tool_result` block to show club members the same snapshot that Claude received.